**Letting the user say no to a command**

Agents on Claude Managed Agents (beta) run bash commands in a sandbox. A developer may want the person chatting to see each command ahead of execution and either permit it or refuse it, without leaving the conversation. One of Anthropic's runnable samples has this behavior: an inline Allow/Deny gate renders for each bash command prior to its run. That sample is the spreadsheet analyst built from assistant-ui primitives, located at `managed-agents/assistant-ui` in `anthropics/claude-quickstarts`.